A chess-training site generates weekly game reviews and wants April's batch produced under exactly the same instructions as March's, even though coaches keep editing the reviewer's prompt. The developer has been pasting each old prompt into a spreadsheet.

Claude Managed Agents already keeps that history. An agent is a versioned config, and every update through `POST /v1/agents/{id}` that changes it creates a new immutable version. A session, meaning one run, can pin to a particular version when it is created, which makes runs reproducible.

Store `agent.version` along with `agent.id`. In `POST /v1/sessions`, pass the object form `{type: "agent", id, version}` as `agent` to get March's version. The string shorthand, `agent: "agent_abc123"`, uses the latest version, so it would pick up the coaches' edits. Sessions already running keep their pinned version when the agent changes.